The developer of a podcast show-notes generator notices that an uploaded transcript file has vanished. He wants to look for the delete call in Google Cloud's audit logs but doesn't know which kind of log to search.

His app runs on Claude Models on Google Cloud (Anthropic managed), whose Google Cloud service is `claude.googleapis.com`. That service has two audit log types: Data Access and Admin Activity. Data Access is the type for every route unless the route is documented as an exception.

The Messages, Message batches, Models, Files and Skills routes carry no such exception. That makes `DELETE /v1/files/{file_id}` a Data Access route, just like `POST /v1/messages` and `POST /v1/messages/batches`. He should look under Data Access rather than Admin Activity. Data Access logs are something he turns on, so he first checks that this was done.